A developer of a tabletop-game narrator knows that her Claude API requests carry a setting that Anthropic has deprecated. Her plan is to stay on an older model forever, and she believes that this alone keeps the setting working.

That plan covers only one of two routes by which a deprecated request parameter can stop working. First, a new model can reject it. Second, a new API version can remove it for every model, older ones included.

`temperature`, `top_p` and `top_k` show both routes. On API versions before `2026-10-21`, Claude 4.7 and later models and Claude Mythos Preview return a 400 error when one is set to a non-default value. API version `2026-10-21` removes them, so they return a 400 error there whatever the model. She should review deprecated parameters when changing either the model or the API version.